**EFS storage says "Ready". Does that mean a workspace is using it?**

*My bucket for Enterprise Frontier Safeguards went from "Needs setup" to "Ready" in the Claude Console, so I figured it was in use.*

Not yet. For customer-owned storage (your own Amazon S3 or Google Cloud Storage bucket) with Enterprise Frontier Safeguards, which is in beta, **Ready** tells you that the bucket passed **Test setup** and that no workspace uses it. The label you're waiting for is **Active**.

These four statuses are easy to mix up:

- **Needs setup:** the bucket hasn't passed **Test setup**.
- **Ready:** **Test setup** passed, but no workspace uses the bucket.
- **Active:** a workspace is set to use the bucket.
- **Failed last check:** the latest check of the bucket didn't pass.